A developer whose app runs on the Claude Agent SDK may want a sidebar of past conversations, where users can open an old session, give it a new name, tag it, or fork it. No custom transcript parser is needed for this. The Claude Cookbook shows how to list, read, rename, tag, and fork on-disk Agent SDK sessions in its March 2026 recipe "Building a session browser," found at platform.claude.com/cookbook.